Calling Claude Haiku 4.5 across cloud platforms meant tracking several spellings. Claude Models on Google Cloud used `claude-haiku-4-5@20251001` when Google managed and `claude-haiku-4-5-20251001` when Anthropic managed, while Microsoft Foundry and Claude Platform on AWS both used `claude-haiku-4-5`. For Claude Haiku 5.5, these four offerings share one string. Whichever of the three older spellings the code holds, the replacement on those platforms is `claude-haiku-5-5`.